Suppose a call to Claude went out earlier with a certain `messages` array, and the history has since grown by a reply and several more exchanges. Summarizing precisely that earlier array, with nothing added or dropped, and retaining all the later messages puts the split at the end of a request already made. In keep-tail compaction, a Messages API beta using `compact-2026-09-04`, such a split satisfies the cut-position condition, which is one of the requirements for thinking blocks in kept turns to stay valid on a model with preserved thinking.